**So Claude Cowork basically replaces regular Claude chat now?**

Not in Austin Lau's view. The Anthropic growth marketing lead wrote in June 2026 that chat is not the "old" thing, and he drew the line by what comes out: "Chat is for when the output is a thought in your head, and Claude Cowork is for when the output is something you'll hand to someone else." He said he still uses chat extensively, for talking through a positioning problem, pressure-testing an idea before he commits to it, and asking random questions, such as why his dog keeps licking the bed.